**Briefing: the numbers and tools in Function Health's Claude marketplace listing**

**Subject.** Function Health has a listing on the Claude marketplace (claude.com/marketplace/plugins/function) and can be added to Claude. The listing says that getting nutrition plans, asking health questions and securely viewing lab test results are open to Function members.

**Two figures.** The listing gives two numbers about the Function service, and each counts something different.

- 160+ is the number of lab tests per year that Function includes.
- 1,000+ is the number of diseases that those tests are meant to monitor.

Both numbers are written with a plus sign, and only the first is tied to a period of time, a year. Both are the listing's own claims.

**Other stated aims.** Disease monitoring is one of three purposes that the listing attaches to the yearly tests. A second is to "help uncover possible causes of unexplained symptoms." A third is to "create a roadmap for feeling your best."

**Three tools.** The Function Health listing names these tools, in this order:

1. Health Summary
2. Biomarkers
3. Health Action Plan / Meal Plan

**Short form.** On the Claude marketplace, Function Health is described in a single line, "Lab test insights, health answers, nutrition plans." Behind that line are a claimed 160+ annual lab tests, 1,000+ diseases that the tests are said to monitor, and three named tools.